**Inherited a big Python agent codebase. What do I grep for to find history trimming that breaks Claude's preserved thinking?**

Start with these two shapes:

```python
messages[-N:]                                # rolling_truncation
summarize(messages[:-k]) plus messages[-k:]  # tail_kept or compaction_summary
```

Then search for keep-last logic and window-size settings, which also lead to `rolling_truncation`. These names are the pattern words that the Claude API's diagnosis header reports when a replayed `thinking` block fails the prefix check because the history before it changed.

Two less obvious cases report as `tail_kept`. One is keep-first truncation, where the opening message is preserved while a run of older turns after it is cut. The other is a summary that the conversation record can't see, so the older turns appear removed.